To tell that a newsletter has gone unopened or that a message came from a retailer, an inbox assistant needs to see message text, sender details and read status. Claude in Chrome gets all three by operating in the Gmail session that the user has open in the browser. This creates one requirement for an email cleanup: sign in to Gmail first, and only then begin the session with the Claude in Chrome extension.